Enable artifact connectors is a setting on Claude Team and Enterprise plans that lets users work with artifacts that read from and write to their connected apps. It is found in Organization settings > Capabilities, under Visuals. The setting is a single on/off choice for the whole organization, and admins can't use it to limit which apps artifacts can reach.